# Pairing session: setting effort for a Claude Haiku 5.5 travel bot

*Two engineers discuss `output_config.effort`, the Messages API setting for how many tokens Claude spends.*

**Noor:** The bot mostly routes messages and extracts dates. Is Claude Haiku 5.5 the right model?

**Teo:** It's aimed at high-volume, latency-sensitive jobs like classification, extraction and routing. All five levels work. `medium` covers most work, agentic coding included.

**Noor:** And `low` for small talk?

**Teo:** Yes. It's the cheapest and fastest level, good for chat, short tool tasks and simple bulk requests. Keep it away from the long itinerary agent, though. In long agent prompts, Haiku 5.5 at `low` is likelier to skip a search or a check, or to stop early. Longer agent tasks, knowledge work and strict instruction following call for `high`.

**Noor:** Can one conversation use both levels?

**Teo:** On supported platforms, a per-message `output_config` changes effort midway and the prompt cache survives. Claude Sonnet 5.6 and Claude Opus 5 offer it on supported platforms too, and Claude Fable 5.1 and Claude Opus 5.5 support it.

**Noor:** I currently send `thinking: {"type": "disabled"}`.

**Teo:** Then a per-message change of level gets a 400 error, on Haiku 5.5 and on Opus 5. Those two also reject disabled thinking at `xhigh` or `max`. Omit the field or send `thinking: {"type": "adaptive"}`.

**Noor:** Why not run itineraries at `xhigh`?

**Teo:** Only if evals show better quality, and then compare performance, cost and speed with Sonnet 5.6. Remember that Sonnet 5.6, like Opus 5.5, refuses disabled thinking at every level.